Dmitri's prototype works well: his application and the program that supplies its GitHub tools sit on one machine and talk through standard input/output. Now his operations team asks for the two to communicate over a network instead, and he wonders whether he has to abandon the approach. He does not, because the Model Context Protocol (MCP) is not tied to one transport. The MCP client, which lives in his application's server, and the MCP server, which provides the tools, can also be connected over HTTP, over WebSockets, or over various other network protocols. For example, his client can talk in both directions with an MCP server for GitHub over WebSockets. Standard input/output on a single machine is the most common setup, and these network options are available when a deployment calls for them.